Suppose Claude asks to edit text at a memory path that turns out to be a folder. The recommended reply from a handler for the Claude API memory tool is a "file does not exist" error. This directory rule covers two commands, `insert` and `str_replace`, which both edit file contents. The `delete` and `rename` commands differ, since they accept directories as well as files.